An engineering lead at a logistics startup, Priya, retypes the same design wishes every time her team has Claude build an internal screen, and she forgets half of them.

A reusable block already exists in the Claude Cookbook's frontend aesthetics guide (October 2025). It is named `DISTILLED_AESTHETICS_PROMPT`, its text is wrapped in `<frontend_aesthetics>` tags, and it covers four design areas: typography, color and theme, motion, and backgrounds. Priya can append it to her system prompt or to her CLAUDE.md file.

In Python, the guide joins it to a base system prompt. Here `BASE_SYSTEM_PROMPT` sets the role, stack and output format, and `generate_html_with_claude` is the guide's own helper, which streams from `claude-sonnet-5-5` with the Anthropic Python SDK and saves the HTML:

```python
USER_PROMPT = "Create a SaaS landing page for a project management tool"
generate_html_with_claude(BASE_SYSTEM_PROMPT + "\n\n" + DISTILLED_AESTHETICS_PROMPT, USER_PROMPT)
```